**Resuming a Claude Code session and the prompt cache**

Resuming a session in Claude Code does not automatically mean starting uncached. The next request reads from the prompt cache whatever part of its prefix, the start of the request, meets two conditions: it is unchanged, and it is still within the cache lifetime. The cache lifetime is the period of inactivity a cached prefix survives before it expires.